Support tickets for a bike-sharing app are triaged by a Python worker on Kubernetes. Its author started writing code to read the pod's token file and pass account IDs around by hand before calling Claude.

With Workload Identity Federation (WIF), the Python SDK's `anthropic.Anthropic()` client picks these values up from the pod's environment:

```yaml
env:
  - name: ANTHROPIC_IDENTITY_TOKEN_FILE
    value: /var/run/secrets/anthropic.com/token
  - name: ANTHROPIC_FEDERATION_RULE_ID
    value: fdrl_...
  - name: ANTHROPIC_ORGANIZATION_ID
    value: 00000000-0000-0000-0000-000000000000
  - name: ANTHROPIC_SERVICE_ACCOUNT_ID
    value: svac_...
  - name: ANTHROPIC_WORKSPACE_ID
    value: wrkspc_...
```

The first variable points to the projected service account token. The second holds the ID of the federation rule, and the third is the organization's UUID. `ANTHROPIC_SERVICE_ACCOUNT_ID` names the Anthropic service account, which starts with `svac_`. `ANTHROPIC_WORKSPACE_ID` is required when the rule covers multiple workspaces. The SDK then reads the token from disk on every exchange and refreshes the Anthropic access token automatically.